Account approval from Anthropic has to arrive before an AWS account can opt in to zero data retention (ZDR) on Amazon Bedrock. What gets approved is the AWS account itself. Your end customers, the customers you offer ZDR to, aren't part of it; you check their eligibility and mark them in a separate step. Approval can take a few minutes once the terms are accepted. Should it take more than an hour, contact your Anthropic account team.